A continuous-improvement engineer has a nightly trigger in place and asks whether she can count on the site dashboard being refreshed by each scheduled run.

The morning-plant-pulse skill in Anthropic's Claude for Manufacturing plugin doesn't promise that. It states that whether an unattended, scheduled session can publish is unverified. The run therefore assumes nothing: every time, it checks for the `Artifact` and `ArtifactData` tools, the ones it needs to publish the Operations Command Center dashboard. When they are absent it falls back, offering the page with the line "The dashboard was not updated: [reason]." It never claims that a scheduled run published. The word "updated" is reserved for a run in which the publish returned a URL, so the engineer can check each run's last line for one.